`client.organization.workspaces.rate_limits` gives Python SDK users the workspace endpoints of the Rate Limits API in the Claude Admin API. The other Anthropic SDKs offer these equivalents:

- TypeScript: `client.organization.workspaces.rateLimits`
- C# and Go: `client.Organization.Workspaces.RateLimits`
- Java: `client.organization().workspaces().rateLimits()`
- PHP: `$client->organization->workspaces->rateLimits`
- Rust: `client.organization().workspaces().rate_limits()`

It is separate from `client.organization.rate_limits`, which covers the organization endpoints.